**I thought the inference profile prefix on Amazon Bedrock was only for the old dated Claude models. Can newer ones go without it on `bedrock-runtime`?**

They need it as well. On the `bedrock-runtime` endpoint, you call Claude with an inference profile ID, which is the base model ID with a prefix such as `global.` or `us.` in front. A dateless example is:

```text
global.anthropic.claude-opus-5-5
```

Here `global.` is the prefix and the rest is the base model ID. The requirement spans both naming styles: models of the Claude 4.6 generation and later, and earlier models with dated IDs such as `anthropic.claude-haiku-4-5-20251001-v1:0`. Look up the prefixes listed for the specific model you're calling before choosing one.